**Filling in the perimeter rule**

Chloé, a cloud administrator for a hotel chain, knows that her Google Cloud perimeter is what blocks Claude from the bookings tables. She has the rule editor open and needs the exact values.

For the BigQuery connector in Claude Tag, where staff mention `@Claude` in channels, the VPC Service Controls ingress rule takes three settings:

* Identity: the service account created for Claude.
* Source: any source, meaning an access level of `*`.
* Target: the BigQuery API (`bigquery.googleapis.com`) on the project inside the perimeter.

To confirm the rule, Chloé asks Claude to run the query that failed, and it returns results. One consequence comes with the open source setting: the perimeter doesn't stop a leaked key for this service account, because a request authenticated with any of the account's valid keys passes the rule from any source.